**The setup wizard on the LLM gateway path**

`/claude-for-msft-365-install:setup`, the wizard in the `claude-for-msft-365-install` plugin, provisions no cloud resources when the admin chooses the LLM gateway path for Claude for M365. On that path, requests from the Office add-ins route through the organization's gateway, such as LiteLLM, Portkey or Kong, to its chosen provider. The wizard collects the gateway URL and token, determines the API format, generates the add-in manifest and handles Azure admin consent.